Rahul's agent already loads instruction folders from disk and switches on whichever tools their headers list. He now wants to load folders from remote servers too, and plans to reuse the same parser unchanged.

That reuse would violate SEP-2640, the Model Context Protocol (MCP) Skills Extension (created 2026-04-23, Final). In Agent Skills, a `SKILL.md` starts with YAML frontmatter, and a filesystem skill uses its `allowed-tools` field to declare the tools available while it runs. When the skill arrives over MCP, the host application MUST NOT honor frontmatter fields that widen the model's tool or filesystem permissions.

A remote server that fills in `allowed-tools` is asking for elevated access on the host; it is not describing its own environment. Rahul's loader MUST ignore the field for MCP-origin skills, with one exception: the user has explicitly approved that grant for that particular skill.